`anthropic.com/role` is the Kubernetes label that the `kubectl` commands of a self-hosted Claude Managed Agents database swap select on. Its values there are `server`, `dispatcher`, and `sandbox`. The `server` value finds the name of the server's Deployment in the `cma-server` namespace:

```bash
server=$(kubectl -n cma-server get deployment -l anthropic.com/role=server -o jsonpath='{.items[*].metadata.name}')
echo "$server"
```

Empty output from the `echo` is a signal to confirm that `kubectl` points to the right cluster.